Kenji, a photographer, installed a plugin to deal with client messages in GoHighLevel. Today he needs to look up an invoice instead, and he is curious what else is possible beyond the inbox.

The Conversations & SMS for GoHighLevel plugin from MakeBox has a skill for such requests, `more-gohighlevel-tools`. It reads or changes any part of GoHighLevel other than conversations, and it can show everything MakeBox can do there. The plugin's listing counts more than 700 MakeBox actions, with invoices, contacts, calendars and deals among the areas. The skill's description sets out when it applies: use it when no other installed skill fits, and always before the first tool call. An invoice request matches none of the plugin's conversation skills, so it falls to this one.